Environment variables are the "encrypted/secret side of config" for commercial rates when the Claude for Manufacturing plugin runs in Claude Code. They remain supported there and take precedence over the plant profile route, the alternative in which the `onboarding` skill records rates for the plant. Cowork offers a plugin no such side: it can reach no environment variables and no protected per-organisation store. Without the profile route, every Cowork quote would block on labor, burden and margin, and every morning report would leave downtime unpriced.